Field technicians at a utility talk to Claude in voice mode between jobs. The developer of the company's policy service gets reports that calls sometimes end with a vague error, and nobody sees the carefully worded explanation that the service returns.

That matches how Inference hooks behave with voice. The Claude Enterprise feature asks the organization's AI security server endpoint to allow or deny requests. When the endpoint denies one in voice mode, the call usually ends with a general error message, and the deny reason isn't shown. Technicians need to learn the rules some other way.

Coverage differs slightly too. Voice prompts and tool calls are sent to the endpoint, with tool call checks depending on the **Validate tool calls** setting. A small share of voice tool calls isn't sent, so Inference hooks shouldn't be the only control for voice.